Forced tool use, meaning a request that requires the model to call a tool instead of leaving the choice to it, is a setting that can return a 400 error on Claude Sonnet 5.6 (`claude-sonnet-5-6`). Agentic tool use is a typical workload for this model, and the risk concerns the forcing setting specifically. Anthropic groups forced tool use with prefill and sampling parameters under "Request requirements" in the Claude Sonnet 5.6 migration guide.